A senior developer maintains a C application full of homegrown code for everyday problems, while an analyst down the hall cannot run machine learning on data held in a proprietary system. Both wonder whether changing languages would bring more than new syntax.

Anthropic's Code Modernization Playbook says the advantages of a modern technology stack extend far beyond the core language or framework. Rich libraries, comprehensive tooling and active communities accelerate development and reduce the need to build custom solutions for common problems. The playbook gives two examples that match these colleagues. Organizations moving from C to Java gain access to thousands of open-source libraries. Those moving from proprietary systems to Python unlock data science and machine learning capabilities that it says can transform business operations.